A graduate student in ecology keeps years of bird survey records in several databases hosted on Neon. Her lab's IT coordinator asks her a simple question before she adds anything to Claude: which parts would actually be doing the work on those databases?

For the Neon plugin in the Claude marketplace, the answer has two parts. One is an agent skill named `neon-postgres`, and the other is the Neon MCP Server. The plugin's listing puts it in one sentence: "Manage your Neon projects and databases with the neon-postgres agent skill and the Neon MCP Server."

She can therefore tell the coordinator both what the plugin manages, which is Neon projects and databases, and the two components through which it does so. If the coordinator wants more detail, the listing at https://claude.com/marketplace/plugins/neon has a "View source" link to the plugin source.